**Three runs open when the money runs out**

Say a Claude Managed Agents session (beta) has three dynamic workflow runs open: two are processing documents and one is already idle. Their model requests are charged to the session, so they can bring it to its budget. When that happens, none of the three closes. The two active runs pause, and the client receives `workflow_run.status_idle` for each of them. The run that was idle beforehand produces no such event.